A birdwatching app discovers the user's region only after the chat has begun. Its Python backend has been gluing that detail onto the user's own text, where it carries only end-user weight.

A mid-conversation system message delivers it as an operator instruction instead. With the Claude Python SDK, a plain-text one goes through the standard `client.messages.create` call, placed last in `messages` directly after a `user` turn:

```python
import anthropic

client = anthropic.Anthropic()

response = client.messages.create(
    model="claude-opus-5-6",
    max_tokens=1024,
    system="You help identify birds.",
    messages=[
        {"role": "user", "content": "I saw a small brown bird near a stream."},
        {"role": "assistant", "content": "Did it bob up and down on the rocks?"},
        {"role": "user", "content": "Yes, and it dived underwater."},
        {"role": "system", "content": "The user is in Scotland. Suggest only species found there."},
    ],
)

for block in response.content:
    if block.type == "text":
        print(block.text)
```

The reply arrives as a list of blocks in `response.content`, so the loop checks each `block.type` and prints `block.text` for the `"text"` blocks. The model must support the feature, as `claude-opus-5-6` does.